`purview_sensitivity_labels`, the Compliance API field for an uploaded file's Microsoft Purview sensitivity labels, can be absent or `null`. Either form means that Anthropic recorded no answer about the file's labels. Causes include an organization that doesn't get labels, an upload from before labels were on, and some ways of adding a file. The missing field does not show that the file is unlabeled, since it can still have a label. The field is in beta for Claude Enterprise organizations.